Anyone planning around faster Claude Opus 5 responses in Claude Code should allow for change. Pricing and availability aren't fixed, the API configuration underneath may evolve, and feedback may reshape the feature. Anthropic support is the channel for reporting problems or sending that feedback. These caveats apply because fast mode on Claude Opus 5 carries the research preview label, whereas fast mode for Claude Fable 5.2 and Claude Opus 5.5 is available without it.